Does the Python client need one secret and the worker another? For an always-on self-hosted worker in Claude Managed Agents (beta), a single value fills both slots. Load it from the `ANTHROPIC_ENVIRONMENT_KEY` variable, give it to the client's `auth_token` argument, then give it again to `EnvironmentWorker`. The ID that accompanies it comes from `ANTHROPIC_ENVIRONMENT_ID`. This shared credential is called the environment key.

```python
key = os.environ["ANTHROPIC_ENVIRONMENT_KEY"]
async with AsyncAnthropic(auth_token=key) as client:
    worker = EnvironmentWorker(
        client,
        environment_id=os.environ["ANTHROPIC_ENVIRONMENT_ID"],
        environment_key=key,
        workdir="/workspace",
    )
```